Running a self-hosted Claude Managed Agents release that predates 0.13.0 adds one item to your upgrade preparation. You don't have to install the releases between yours and 0.20.0, but the changes listed for upgrades from 0.14.0 or earlier don't cover everything for a deployment that old. The remaining instructions ship in the 0.13.0 archive, in `CHANGELOG.md`, and you need to follow them too.